To see how an MCP gateway answers good and bad agent identity tokens in self-hosted Claude Managed Agents, pick the ID of an agent the gateway allows, prepare a separate settings file, and have the server binary send tokens of both kinds. If the signing key belongs to root, add `sudo`. The command for this is `check-gateway`, with the agent ID passed in `-agent`:

```bash
./cma-server check-gateway -config check-gateway.yaml -agent agent_011CYm1BLqPXpQRk5khsSXrs \
  -url https://mcp-gateway.example.com/tickets
```